**`resources/read` and skill activation**

`resources/read` is the standard MCP method for reading skill files under SEP-2640 (Skills Extension, created 2026-04-23, status Final), with no skill-specific read semantics added. It is transport that returns bytes, so reading an Agent Skill's `SKILL.md` this way does not by itself activate the skill. Activation happens only through the host's own skill-loading path. That path verifies the content against the skill's entry, applies any required user approval, and opens the window in which the host is acting on the skill.